A ski resort operator runs the connection between Claude and its lift scheduling system on Kubernetes. The server certificate expires soon, and the developer has a new, checked `tls.crt` and `tls.key` on her workstation but needs to get them into the cluster.

On a Helm install of an MCP tunnel in Claude Enterprise that uses your own certificates, the files live in the `tunnel-tls` Secret, which `serverCertSecret` names. From the directory that holds the new files, she updates it:

```bash
kubectl -n mcp-tunnel create secret generic tunnel-tls \
  --from-file=tls.crt --from-file=tls.key --dry-run=client -o yaml |
  kubectl -n mcp-tunnel patch secret tunnel-tls --patch-file /dev/stdin
```

The first command renders the Secret as YAML in a dry run, and the second applies it as a patch. An install with another install name uses that name in place of `mcp-tunnel`. She repeats the update on each install, and the proxy loads the certificate with no restart.